A workplace operations lead exports Slack-related Claude spend per person, then tries to match the IDs against her list of claude.ai accounts. Nothing matches, and the per-person figures add up to less than the total.

Both results are expected from the Claude API's Get Cost By Dimension endpoint (`GET /v1/organizations/analytics/cost`, in beta, sent with `anthropic-beta: analytics-usage-cost-2026-08-24`). With `group_by[]=claude_tag_user_id`, each row's `group.claude_tag_user_id` holds a Slack user ID such as `U0123ABCDEF`, not a claude.ai user ID. It identifies the member to whom Claude Tag (Claude in Slack) usage is attributed.

The field is null for usage that isn't Claude Tag, and for Claude Tag usage with no single user, such as `monitoring` and `proactive` usage that Claude initiated. That explains her shortfall. This grouping cannot be combined with `group_by[]=rbac_group_id` or the `rbac_group_ids[]` filter. Without the grouping, the field stays unpopulated.